Two developers on a bike-rental support bot share a shell script that sets `ANTHROPIC_PROFILE=rentals` before calling `ant`, Anthropic's CLI for the Claude API. Neither has created that saved login, called a profile. One gets an error about the profile, while the other's request goes out with no credential and no note explaining why.

Their `ant` versions differ. From 2.17.0, an `ANTHROPIC_PROFILE` naming a nonexistent profile is an error, unless `ANTHROPIC_API_KEY` or `ANTHROPIC_AUTH_TOKEN` is set. Earlier versions skip the profile silently and don't try the active profile. With no key, token, Workload Identity Federation settings or platform settings, the request is sent without any credential.

Both cases have the same remedy, which is to check the names and create the missing profile:

```sh
ant profile list
ant auth login --profile rentals
```